# How to locate Code Review findings that have no inline comment

Code Review is the Claude Code feature that reviews GitHub pull requests. A finding is an issue that the review reports. Sometimes the title of the **Claude Code Review** check run says issues were found while the diff shows no inline review comments. In that case, four other places on the pull request can hold the findings.

**Step 1: Open the check run table.** Go to the **Checks** tab and select **Claude Code Review**. A severity table there lists findings, each with its file, line, and summary. The table also covers findings whose inline comment GitHub rejected, so a rejected comment doesn't remove the finding from this view.

**Step 2: Look for annotations.** Switch to the **Files changed** tab. When a finding has a line but wasn't posted as an inline comment, it shows up here as an annotation on the lines concerned.

**Step 3: Look for whole-file comments.** Open the **Conversation** tab and scan for a comment from Claude that is attached to a whole file.

**Step 4: Read the review body.** While in the **Conversation** tab, find Claude's review and look for a heading that reads **Additional findings**.

The locations by tab:

| Pull request tab | What to look for |
| :- | :- |
| **Checks** | Severity table with file, line, and summary |
| **Files changed** | Annotations on the affected lines |
| **Conversation** | Whole-file comments, and the **Additional findings** heading |